**A self-redrawing counter without calling `$.state.get` directly**

A counter in a Claude Code mod's pane needs a named value that starts at `0`, a way to fetch it while the `ui.render` hook draws, and a way to raise it when a Button is pressed. The mod doesn't have to call `$.state.get` or `$.state.set` itself, because three helpers wrap them. Naming and defaulting is `atom`, fetching is `read`, and writing is `update`, which receives a function from the old value to the new one:

```javascript
import { atom, read, update } from 'claude-code'

const count = atom({ plugin: 'hello-tabs', key: 'count' }, 0)

// ui.render hook
const n = await read($, count)

// Button prop
onPress: () => update($, count, (value) => value + 1)
```